`organization_mcp_servers_disabled` fills the logs of a florist's ordering assistant, and only on the calls where Claude should check stem availability on a remote server. Nobody has touched the code.

That error code comes from the Messages API when a request includes `mcp_servers` and an organization admin has turned off **Allow access to the MCP connector** in the Claude Console. The `mcp_servers` parameter belongs to the MCP connector, a beta feature for reaching remote Model Context Protocol (MCP) servers directly. The setting is offered on the Claude API, Claude Platform on AWS, and Claude Models on Google Cloud (Anthropic managed).

Self-run MCP clients are outside the setting's reach. The developer can drop `mcp_servers`, connect to the server from the application, and use the Anthropic SDK's client-side MCP helpers, which convert MCP types to Claude API types. In Python (3.10 or later), install them with:

```bash
pip install "anthropic[mcp]"
```